Before handing over an API key for a team channel, a platform engineer asks two questions. Where does the secret go once it is entered? And what stops Claude from sending traffic to some server nobody approved?

Anthropic describes how Claude Tag, which places Claude in shared channels with its own accounts, treats both. When an admin adds a connection to a channel's profile, the credential is stored independently and mapped to that channel's identity, the set of connections and skills Claude holds there. The credential is then injected at the network boundary at request time.

For the second question, outbound traffic to any host an admin hasn't allowed is blocked outright. In practice, the engineer's admin adds the connection to the right channel's profile and allows the hosts that Claude needs to reach for its work.